A maths tutoring app shows the reasoning in a grey panel and the answer beneath it. Its developer filters the Claude reply twice, once per block type, and would prefer a single loop. The Anthropic C# SDK offers `TryPick*` methods on `ContentBlock`, the union wrapper around each item of `response.Content`. They narrow a block to one variant, as an alternative to `.Value` plus `OfType<T>`. Given a `response` from `client.Messages.Create`:

```csharp
foreach (var block in response.Content)
{
    if (block.TryPickThinking(out ThinkingBlock? t))
    {
        Console.WriteLine($"[thinking] {t.Thinking}");
    }
    else if (block.TryPickText(out TextBlock? text))
    {
        Console.WriteLine(text.Text);
    }
}
```

The reasoning is in `t.Thinking` and the answer is in `text.Text`. Since `ThinkingBlock`s come before the `TextBlock`, one pass fills the panels in order. On models such as Claude Opus 5.6, the thinking text is empty unless the request sets `Thinking = new ThinkingConfigAdaptive { Display = Display.Summarized }`.